**For overnight SSH runs I'd prefer that Claude get refused instead of sitting on an approval prompt. Is that possible?**

Yes. Before you start the Claude Desktop SSH session, set `permissions.denyInsteadOfPrompting` to `true` in `~/.claude/settings.json` on the remote machine. Claude Code then denies steps that need your approval instead of stopping to ask. The key requires Claude Code v2.1.319 or later on the remote machine. Remove it when you're back. As long as it stays in the file, Claude Code keeps denying steps that need approval and omits its question and plan tools. You can use this key alone or together with Auto mode or allow rules, which let more steps go through.